**Q: I've used a few Claude plugins before. My understanding is that the research-report piece of Research Report Writer covers more than formal reports, and that a fact check or a comparison would count too. Have I got that right?**

Yes. The research-report component of the Research Report Writer plugin, listed in the Claude marketplace, has a description that says to use it whenever someone asks for a report, briefing, literature review, comparison or fact check. Fact checks and comparisons are both named there, alongside briefings and literature reviews. The description also states what the component does with such a request: it "Answers a research question with figures and quotes taken from the text of the sources." The numbers and quotations in its answer are therefore described as coming from the wording of the sources themselves.